**The `spawn-runner:after-exit` log prefix**

`[runner:hook:spawn-runner:after-exit jti=<order id>]` marks output that the orchestrator of a Claude Code self-hosted environment (public beta on Team and Enterprise plans) collects after its `spawn-runner` hook, which starts on-demand runners, has exited. The output comes from a background process still holding the hook's stdout or stderr. About a second after the hook exits, the orchestrator logs `exited, but a process it started still has the hook's stdout or stderr open`. It then records up to 64 KB more under the prefix and drops the rest. After the orchestrator itself exits, the process's writes to those streams fail.